**Just got Opus 5.5 and want to see what it can do. What should I throw at it first?**

Anthropic's November 12, 2026 article suggests four starting tasks for Claude Opus 5.5. First, ask for a finished spreadsheet or document rather than an outline; Anthropic says it gets there in one pass more often than not. Second, give it a long plan, report, or deck and have it find mistakes and inconsistencies, such as a chart that doesn't match its source data. Third, hand it a research question with no set answer and have it pull sources together and write up a memo, report, or deck. Fourth, try visual work: prototyping an interface, building a website, or illustrating a concept.